Darnell is three weeks into a job at a logistics company and is exploring Claude Code's slash commands by typing them to see what happens. One of them sounds like it concerns his usage allowance. He hesitates, because a colleague said it can message the people who run the organization's account, and he doesn't want to bother them by accident.

The command is `/usage-credits`, and it has a safeguard. Claude Code 2.1.211, released July 15, 2026, changed `/usage-credits` to ask for confirmation before sending a request to organization admins. On that version or later, Darnell sees the confirmation step first and decides there whether the request goes out.

To be sure he has the change, he runs `claude --version` before trying the command. If the number is below 2.1.211, he should update first.